House rules at a travel-itinerary company put every bucket in one central storage account, separate from the account that runs workloads. The company builds trip planners for tour operators with Claude on Amazon Bedrock, and it has agreed to hold one operator's retained conversations itself.

The central account is the wrong home for this bucket. With Enterprise Frontier Safeguards (EFS), retained prompts and responses go to an S3 bucket held either by the platform (the company serving Claude) or by its end customer (the tour operator). When the platform is the holder, the bucket belongs in the AWS account that makes the requests. Placed in any other account, the platform's own transcripts can leave out its system prompt and tool definitions. The itinerary company should therefore create the bucket in the account that carries its Bedrock traffic and make an exception to its storage convention.